**I've got a few things spread across my Scalable account, including some money in Overnight Savings and a fixed-term deposit. If I connect the Scalable Capital plugin to Claude, will it only show me my stocks?**

No, the Scalable Capital plugin for Claude shows considerably more than securities positions. Through it you can review your Scalable portfolios and the holdings inside them, their performance, your cash and your transactions. It also covers Overnight Savings and fixed-term accounts, so both of the products you mentioned are within what you can review in the chat. Market information is available as well. This viewing of account information depends on first authorising the connection between your Scalable account and Claude.